**Getting a `groups` claim to an LLM gateway from Claude Desktop**

An administrator who wants team-level budgets at an LLM gateway may need a `groups` claim in each user's single sign-on token. The place to add it is the identity provider's authorization server, not the desktop app. Claude Desktop can't supply it, because the app passes the provider's token along unchanged, with no claims inserted, dropped, or edited. What the app does control is which scopes it asks for at sign-in. For a non-default scope, the field to set is `scopes`, inside `inferenceGatewayOidc`.